# Case study: three Claude API code paths in one Ruby codebase

A team maintains a Ruby codebase that reaches the Claude API from three places. The application already emits OpenTelemetry spans, the records of individual operations that make up a trace. Each code path needs its own tracing decision.

**The request handler** uses the Anthropic Ruby SDK, and the team wants its Claude API activity to appear under the handler's own spans. It gets a client with tracing configured:

```ruby
client = Anthropic::Client.new(open_telemetry: {tracer_provider: OpenTelemetry.tracer_provider, traces: {content_mode: :content}})
```

Because the SDK sends the request, the link to the application's trace comes from making the call while inside one of the application's spans.

**The smoke test** also uses the SDK, but nobody wants to read its traces. It gets a second client, which can exist alongside the first:

```ruby
quiet_client = Anthropic::Client.new(open_telemetry: false)
```

Setting `open_telemetry:` to `false` switches tracing off for that client, while `client` keeps its own configuration.

**The older import script** builds raw HTTP requests and never touches the Anthropic SDK. Its requests are linked by the other available method: the active span's trace context, the data identifying the current span and trace, is injected into the request headers. One line, given the script's `headers`, performs the write:

```ruby
OpenTelemetry::Trace::Propagation::TraceContext.text_map_propagator.inject(headers)
```

The same line would apply if the script used some other client in place of raw HTTP.

| Code path | Transport | Decision |
|---|---|---|
| Request handler | Anthropic Ruby SDK | Traced client, called inside an application span |
| Smoke test | Anthropic Ruby SDK | Client with `open_telemetry: false` |
| Import script | Raw HTTP | Trace context injected into headers |